**Q: I saved a credential in a vault with the Claude API. How do I look up just that one credential again?**

Use the Retrieve a Credential endpoint, which is part of the Claude API beta. It is a GET request that addresses one credential inside one vault:

```
GET /v1/vaults/{vault_id}/credentials/{credential_id}
```

Replace `{vault_id}` with the identifier of the vault that holds the credential, and `{credential_id}` with the credential's own unique identifier. Anthropic's sample requests for this endpoint send the header `anthropic-beta: managed-agents-2026-04-01`. The call returns that single credential as a `BetaManagedAgentsCredential` object. It won't give you the secret back, because sensitive fields are never returned in responses.